An app that creates, changes and removes Zoom Phone monitoring groups deals with three separate granular OAuth scopes, one per operation. Creating a group needs `phone:write:monitoring_group:admin` or `phone:write:monitoring_group:master`. Updating an existing group needs `phone:update:monitoring_group:admin` or `phone:update:monitoring_group:master`. For deletion, the scope is `phone:delete:monitoring_group:admin` or `phone:delete:monitoring_group:master`. These pairings come from the Monitoring Groups table in `granular-scopes.md`, the OAuth reference that ships with the Zoom plugin for Claude in the anthropics/knowledge-work-plugins repository.